**Q: What else disappears when a plugin gets deleted through the Plugins API? Settings? Sharing?**

That depends on who owns the Plugin. When a Claude Enterprise organization calls `DELETE /v1/organizations/plugins/{plugin_id}` on an organization-owned Plugin, the Plugin's installation settings are deleted along with it. When the target is a member-owned Plugin, its shares are withdrawn and its owner no longer has it.

In both cases the Plugin and all of its versions are removed permanently, just as if an administrator had deleted it in claude.ai. For a member-owned Plugin, note that the call does more than end the sharing: the member who owns it loses the Plugin as well.